`name`, `description`, `system` and `metadata` are the fields that identify, describe, instruct and annotate a Claude Managed Agents agent. `name` is a required human-readable string. `description` is an optional string describing the agent, `system` is an optional string containing the system prompt, and `metadata` is an optional object of arbitrary key-value pairs.

```json
{
  "name": "Invoice helper",
  "model": "claude-opus-5-6",
  "description": "Answers questions about invoices",
  "system": "Reply briefly and cite invoice numbers.",
  "metadata": {"team": "finance"}
}
```

`model` appears here because it is the other required field.